**Q: I lead a sales team. If I set up the Brand Voice plugin, can I enforce our guidelines across all my reps at once?**

Not yet, according to the plugin's README. It states that Tribe AI's Brand Voice plugin for Claude Cowork currently works at the individual level, and it describes team-wide enforcement as "coming soon," without giving a date. Enforcement here refers to the feature behind the `/brand-voice:enforce-voice` command, which writes content such as sales emails and proposals against the brand guidelines. As the README describes the plugin, that works for an individual user, and enforcement across a whole team is still to come.